**Q: I've checked `app.connect()` and the iframe height, and my MCP App is still invisible in Claude. The server runs locally via `claude_desktop_config.json`. I'm out of ideas.**

If that local server can also serve Streamable HTTP, test it over a second connection. Expose the server through a tunnel and add it to Claude as a custom connector by URL, keeping the local connection as well. On Team and Enterprise plans, an Owner adds the connector for the organization. Switch the connector on in a chat, make the same tool call on each connection, and compare the outcomes. You can send feedback describing what you tried and saw.

Be careful with the tunnel: when the server has no sign-in, its tools can be called by anyone able to reach the tunnel's URL. Close the tunnel the moment you finish.